**Q: Before I write any code, can I poke at the Claude API from a browser? And once I do start coding, what has to be in place?**

Yes, open the playground in the Claude Console at `platform.claude.com/playground`. It exists so you can try the API in your browser first.

For real use of the Claude API there are two prerequisites. The first is a Claude Console account, available at `https://platform.claude.com/`. The second is some way to authenticate, and the right one depends on where your code runs. On your own computer, for instance, you sign in with the CLI by running `ant auth login`.